**Recipe: a Python check that your advisor prompt still contains the Hard rule**

System prompts get edited, and a clause can disappear. This check is for applications using the advisor tool on the Messages API (beta header `advisor-tool-2026-03-01`), which lets an executor model consult a stronger advisor model. Anthropic's coding block for Claude Haiku 4.5 and its checkpoint block for Opus executors end with the same paragraph, so one constant covers both.

```python
HARD_RULE = (
    "Hard rule: your first write_file, edit_file, or state-changing bash call "
    "on a task must be preceded by an advisor call in the same or an earlier turn. "
    "Read-only orientation commands (ls, cat, grep, find) are not state-changing. "
    "This is a checkpoint, not a difficulty judgment. "
    "It applies to one-line edits too."
)

def has_hard_rule(system_prompt: str) -> bool:
    return HARD_RULE in system_prompt
```

Run it only on agents meant to carry one of these blocks, and assemble each prompt the intended way.

- **Haiku 4.5, predominantly coding or write tasks:** remove the standard suggested timing and advice blocks and put the Haiku block in their place. That single block already handles when to call and how to weigh the advice. It also adds a consult for design, architecture, and risk questions that touch no file, followed by the Hard rule.
- **Opus, observed under-calling:** add the checkpoint block to the existing system prompt. It is not a default.

The sentence about `ls`, `cat`, `grep`, and `find` has a history worth recording in a comment. Anthropic added this read-only carve-out to both blocks after measurement. The reported gains (roughly 7.5 percentage points for Haiku on an internal coding benchmark, roughly 7 to 10 for Opus on under-calling tasks) therefore describe close variants of the wording above.